**QuickBooks Payroll in the payroll-prep skill**

QuickBooks Payroll is, for the payroll-prep skill in Anthropic's small-business plugin, "a first-class source, not a fallback." According to the skill, it carries the full employee roster with pay type, rate and frequency, employment status and PTO (paid time off) policy balances. It also holds the pay schedule with its frequency, and the last completed run with per-employee gross pay, hours and tax lines. Where hours came from a timesheet, the record says so.